**We already keep our workforce data in Visier. I assume that's all I need to use the Visier integration from the Claude marketplace, with no other subscription involved. Is that right?**

No, there is a further condition. The Visier listing in the Claude marketplace says plainly, "Requires a Vee subscription." Vee is what you direct your questions to: the listing describes the integration as a way to "Ask Vee questions about your people and work data in Visier." Your data in Visier is the subject of those questions, and the Vee subscription is the stated requirement for asking them. Check that you have one before you add the Visier integration to Claude.